**Reading the settings that really apply to an organization**

*I have users, roles and groups in my dashboard from the Compliance API. Is there a way to also show which settings an organization is running under?*

Use the effective-settings endpoint of the Claude Compliance API. The directory endpoints tell you which organizations, users, roles and groups exist, and the effective-settings endpoint complements them by returning the settings actually in force for one organization. Its response covers three areas: data privacy, security, and capabilities. Because it reports on a single organization, a dashboard spanning several linked organizations queries it for each one. The call needs a Compliance Access Key with the `read:compliance_org_data` scope.